The size of a job points to an approach in the Claude Agent SDK. Work that fits inside one context window is within reach of a single agent. A few tasks delegated per turn is the scale of subagents, the workers a lead agent spawns. A job that needs dozens to hundreds of agents in one run matches a dynamic workflow, where an orchestration script coordinates them. Python access to workflows starts at `claude-agent-sdk` 0.2.90, and the many subagents use substantially more tokens.